**Where memory notes and tokens go when a swap is undone**

Downloading transcripts does not preserve Claude's memory notes in Claude for M365, nor Outlook's scratchpad, draft preferences or learned writing style. If those items, or any chats, skills and connector tokens, were created while an earlier store was swapped in on Windows, one copy alone survives an undo. That location also carries a copy of the earlier store, is unaffected by sign-out, and must be handled as a secret. Wait for the user's confirmation before removing it. It is the set of `https_pivot.claude.ai_0` folders that the undo moved outside the Office folder.